`tools=[{**tool, "strict": True} for tool in tools]` turns on strict tool use in the Python SDK version of a request migrated from Claude Opus 5, where it used `tool_choice={"type": "tool", "name": "get_weather"}`. On Claude Opus 5.6 it reads:

```python
client.messages.create(
    model="claude-opus-5-6",
    max_tokens=1024,
    tools=[{**tool, "strict": True} for tool in tools],
    tool_choice={"type": "auto"},
    messages=[
        {
            "role": "user",
            "content": "What is the weather in Paris? Use the get_weather tool.",
        }
    ],
)
```

The comprehension marks all tools as strict. Production code should apply `strict: true` only to custom tools whose `input_schema` fits the JSON Schema limitations.